**Which model does a dream's work**

One model handles everything that a dream does: the model named in the request that created it. Dreams are the asynchronous memory-reorganizing jobs of the Claude API's beta Dreams API. A create request may supply just a model ID, yet code that reads the response should expect the model in object form every time. That object's type is `BetaDreamModelConfig`.